**My Claude request has a short-lived context block first and a long-lived reference manual after it. Can I give them 5 minutes and 1 hour in that sequence?**

Not in that sequence. A single Messages API request can carry both 1-hour and 5-minute `cache_control` breakpoints, but entries with the longer TTL (time to live) must come first. A 1-hour entry has to appear before any 5-minute entry, so move the manual to the front:

```json
"system": [
  {
    "type": "text",
    "text": "<reference manual>",
    "cache_control": {"type": "ephemeral", "ttl": "1h"}
  },
  {
    "type": "text",
    "text": "<session context>",
    "cache_control": {"type": "ephemeral"}
  }
]
```

The second breakpoint has no `ttl`, so it uses the 5-minute default. Several 1-hour breakpoints followed by one final 5-minute breakpoint is also a valid layout.